# Design note: a latency sweep for an agent on the Claude API

**Goal.** Find the fastest configuration that still meets the accuracy bar, following the approach of the Claude Cookbook's latency optimization notebook in Python.

**Quantity to minimize.** The target is seconds per task, called time to last token (TTLT). It is approximately the number of model calls times the time to first token (TTFT), plus output tokens divided by output tokens per second (OTPS), plus latency outside the model such as tool lookups or network hops. Every candidate change should lower at least one of those three terms.

**Settings to vary.** The baseline is Claude Opus 5.5 at medium, its default effort, with adaptive thinking.

| Setting | Request field | Values |
|---|---|---|
| Effort | `output_config={"effort": ...}`, per request | `"low"`, `"medium"`, `"high"` |
| Thinking | `thinking={"type": ...}` | `"adaptive"` as baseline, `"disabled"` (off) for Claude Haiku 5.5, `"between_tools"` for Claude Sonnet 5.5 |

**Reporting.** Each configuration gets two figures. The median, p50, is the time within which half of the tasks complete and represents the typical user. The p90 figure is the time within which 90% complete and represents the slow experience.

**Bounding each task.** The notebook stops a whole task at 60 seconds. Each streamed call receives whatever time is left as its timeout:

```python
start = time.perf_counter()
request["timeout"] = deadline - start
```

When the deadline is reached, the reply is cut off and `TimeoutError` is raised. No retry follows.

**Known limitation.** The deadline is not a strict ceiling. If a connection falls completely silent, it closes only once the silence has lasted as long as the time that was left at the moment of sending, so that call may overrun the deadline.